**Choosing how firmly to ask for a Claude Code subagent**

How strongly you want a subagent used determines which method fits in Claude Code. For a suggestion that leaves the decision to Claude, just write the name in ordinary words, as in "Have the code-reviewer subagent look at my recent changes"; Claude typically delegates. To tell Claude to run it for a single task, @-mention it. To make the entire session operate as that subagent, use the `--agent` flag or the `agent` setting. Together these are the explicit invocation patterns, meant for cases where Claude's automatic delegation falls short.